Cache reads stay at zero in the logs of a travel-itinerary agent, even though its developer believes that prompt caching is switched on. The agent calls the Claude API repeatedly within one conversation, and each turn feels as slow as the last.

The diagnosis starts with reading the loop and checking two things. First, is a cache breakpoint set at all? Second, does anything edit, trim or reorder earlier messages, `system` or `tools` between calls? In this agent, that might be a helper that rewrites `system` on each turn, or code that rebuilds `tools` in a different order.

The `/claude-api latency-optimize` workflow makes both checks when told that caching isn't working, and it reports what it finds. If nothing changes earlier content, it says so. If something does, it names the place and offers `/claude-api preserved-thinking-migration` once.